# How to plan an upgrade of the Anthropic Java SDK to 2.62.0

These steps suit a project that moves to Anthropic Java SDK 2.62.0 (2026-09-10) from 2.59.0 and wants to adopt what the intervening releases added.

**Step 1: extend `web_fetch` error handling.** The `web_fetch` tool gained the error code `content_too_large` in 2.62.0. Add a case for it wherever the application inspects that tool's error codes.

**Step 2: measure streaming again.** The release changed two things for performance. Tool input JSON was appended in place, and text deltas (the incremental pieces of streamed text) were buffered rather than causing blocks to be rebuilt per delta.

**Step 3: review Managed Agents session setup.** Mounting a public GitHub repository without an `authorization_token` became supported in 2.62.0, so the token can be left out for public repositories. Auto mode tool permissions for Managed Agents were added in that release too.

**Step 4: adopt the user profile additions.** They came in two stages:

- 2.60.0 (2026-09-01) added the `external_user_onboarded_at` field and sorting of the profile list by name through `order_by=name`.
- 2.62.0 added `external_user_details` and the beta value `user-profiles-2026-09-04`.

**Step 5: revisit workspace handling.** A project with multi-workspace credentials can use the `workspace_id` request option, introduced in 2.61.0 (2026-09-04). The helpers for accessing the workspace ID in response headers are older. They date from 2.55.0 (2026-08-18), so a project on 2.59.0 already has them.